`ant beta:sessions connect` covers different threads of a multiagent Claude Managed Agents session depending on the view. The terminal view of this `ant` CLI command follows the primary thread only, which includes the messages between the coordinator and its subagents. With `--web`, the command serves a browser viewer that follows every thread.

```sh
ant beta:sessions connect sesn_011CZkZAtmR3yMPDzynEDxu7          # primary thread only
ant beta:sessions connect sesn_011CZkZAtmR3yMPDzynEDxu7 --web    # every thread
```